A product analyst using the Baton plugin in Claude Code wants to try its review tools and learns that they need a key from an outside service. She has never set one up, and she would prefer not to paste the key into the chat window.

Baton includes a skill for this, `baton-key`. It walks the person through two steps: getting an OpenRouter key, and storing it where Baton's review tools can use it. Those tools are `baton_review`, `baton_sift` and `baton_corpus`. The skill is designed so that the key never enters the conversation at any point in the process. She follows the guided steps herself, and the key ends up stored for the review tools without having been typed into a message to Claude.